**Troubleshooting `400` and `404` in the Claude Enterprise Plugins API**

*Symptom: `DELETE /v1/organizations/plugins/{plugin_id}/installation_settings/organization` returns `404`, yet the organization-owned plugin exists.*

The plugin probably has no organization-wide setting to delete. A target that holds no installation setting of its own answers `404` on removal, and a plugin that inherits its marketplace's default is in that state for the `organization` target. Check `organization_installation_preference_inherited`. A successful removal of the `organization` setting sets it to `true`, after which the plugin tracks the marketplace default as it changes, while group settings stay untouched. If it is already `true`, the desired state has been reached. A group target without a setting also returns `404`.

*Symptom: `GET /v1/organizations/plugins/{plugin_id}/shares` returns `404`.*

Shares record who a member has shared their own plugin with, so an organization-owned plugin gets `404` from this endpoint. Its access is described by installation settings. A member-owned plugin that its owner never shared is not an error case: the list comes back empty. Treat an empty page as final only when `next_page` is `null`.

*Symptom: a request that carries a marketplace ID returns `400`.*

The value given as `marketplace_id` does not start with `marketplace_`. Passing a marketplace's name, such as `engineering-tools`, in place of its ID has this result. A well-formed ID looks like `marketplace_01VbNcMxZaSdFgHjKlQwErTy`.

*Symptom: the marketplace ID has the right prefix but the response is `404`.*

Either the ID does not resolve to a marketplace, or the marketplace belongs to a different organization. Both cases give the same status. `GET /v1/organizations/plugin_marketplaces` shows the IDs of the organization's marketplaces and its members' personal ones.